**Who to ask when the identity provider blocks a Claude Code cloud session**

Your GitHub Enterprise administrator or your Microsoft Entra ID administrator is the person to contact when an identity provider policy denies Claude access to a repository while Claude Code is starting a cloud session. Ask them to allow Claude in the policy, then rerun the command, for example `/autofix-pr`. Claude Code identifies this case by reporting that the GitHub organization's identity provider (Microsoft Entra ID) "has a Conditional Access policy that is blocking Claude".